Asked to draw a one-slide picture of how a big company protects its use of AI, a consultant looks for a real example with named parts. Philip Martin, Uber's Chief Information Security Officer, outlined three in an interview Anthropic published on October 13, 2026. The first is AI Detection and Response (ADR), Uber's open-sourced product for gathering real-time telemetry and taking real-time action in its agent harnesses. The second is Anthropic's Enterprise Frontier Safeguards, and Martin stated its connection to ADR as an expectation: "I think we'll see Enterprise Frontier Safeguards feed into ADR as a data source." The third is Uber's LLM gateway, which builds a perimeter and controls how AI is used within Uber. Martin said these together make up Uber's overall AI security architecture.